Who has to write a summarization prompt for long conversations? Only developers whose own code condenses the history. If the server handles the job, the model is already told what to keep, because server-side compaction does this on its own. Client-side compaction is the case that calls for an explicit instruction listing what the summary has to preserve, and Claude Fable 5.1 responds well to that kind of instruction.